When hierarchical ASM JSON is flattened so that each measurement is one row, the analyst, timestamp and instrument details have to be repeated on every row. One way to do that is to read each technique document's `measurement-aggregate-document`, put `analyst` into the `analyst` column and `measurement-time` into `measurement_datetime`, combine them with the device info in a single common dict, and copy it for each item of `measurement-document`:

```python
for meas in meas_agg.get("measurement-document", []):
    row = {**common}
```

The instrument-data-to-allotrope skill's flattening guide (bio-research plugin, anthropics/knowledge-work-plugins) takes this approach in its `flatten_asm` function.